Automatic breakpoint placement in Claude API prompt caching is triggered by passing `cache_control` at the top level of `messages.create()`. The API then puts the breakpoint, the point where the cached prefix ends, on the last cacheable block of the request. This is the simplest option for code that has no need for fine-grained placement. The alternative is explicit markers on individual blocks, and a request may carry at most 4 breakpoints.

```json
// top-level field of the messages.create() request
"cache_control": {"type": "ephemeral"}
```